**Q: We hold ETH in six different wallets and Tres Finance has us in by_asset cost basis mode. I assume each wallet needs its own ETH inventory account?**

No. According to the tres-erp-rule-suggestions skill in the TRES Finance plugin, multiple wallets holding the same asset share one inventory account in by_asset mode, where inventory is organized by asset class. The shared account matches the cost basis pool. All six wallets would be covered by a single rule with no wallet condition:

`asset_class=Ether → inventory_account=<ETH account>`

Inventory rules keyed on individual wallets belong to the other cost basis mode, by_wallet, where `wallet` is the primary condition.